**Architecture decision record: thinking settings for a travel-booking assistant on Claude Haiku 4.5**

*Context.* The assistant searches fares with tools and runs on the Claude API and on Claude Platform on AWS. We want Claude Haiku 4.5 to reason before answering and between tool calls.

*Decision 1: use extended thinking.* This is the deprecated mode with a fixed `budget_tokens` value. No alternative exists on our model, because Claude Haiku 4.5 has no adaptive thinking. Falling back to Claude Opus 4.5 wouldn't change that, and neither would Claude Sonnet 4.5, Claude Opus 4.1, Claude Opus 4 or Claude Sonnet 4 on platforms that still serve them.

*Decision 2: leave tool selection to the model.* Extended thinking permits only `auto` and `none` for `tool_choice`, so searches use `auto` and closing summaries use `none`. We follow the general rules for thinking with tool use, and we treat `temperature`, `top_p` and `top_k` as limited while thinking is on.

*Decision 3: fix one budget per conversation.* We rejected raising the budget for multi-city trips. A new `budget_tokens` value causes cached messages to miss and may do the same to cached tools and system prompts. Counts from a Claude Sonnet 4.6 conversation with a breakpoint in the first message illustrate it: a repeated budget of 4,000 read 1,370 tokens from the cache, and a move to 8,000 read zero and wrote those 1,370 tokens anew.

*Decision 4: send the interleaving beta unconditionally.* Both of our platforms accept `interleaved-thinking-2025-05-14` for any model and ignore it where it has no effect. Amazon Bedrock (`bedrock-mantle`) and Claude Models on Google Cloud, in its Anthropic managed and Google managed forms, behave the same way, so expanding to them needs no model-specific condition.